**An `ant auth login` profile after a Claude Code login expires**

An `ant auth login` profile is a saved Anthropic credential written by the `ant` CLI, and Claude Code can use it when a stored claude.ai login has expired. Requests that use such a saved credential are billed to that credential's organization. The fallback isn't guaranteed on a Team or Enterprise plan: there, requests can fail with `Login reached its time limit` or `Login expired` even though another credential is saved. Running `/login` signs in to claude.ai again.